**Gateway-side search and LiteLLM's `websearch_interception`**

Gateway-side search is the Claude Desktop on third-party (3P) option in which the inference gateway runs web searches itself. The search key therefore stays on the server and never reaches end-user devices. On LiteLLM proxy server, you enable `websearch_interception` in `callbacks` and configure a search backend in the proxy. The gateway then intercepts the model's `web_search_20250305` request, performs the search, and hands the results back to Claude Desktop.